**I run a Tumblr blog and use Claude. Is there any add-on built for writing Tumblr posts?**

Yes. The Claude marketplace on claude.com lists a plugin called "Tumblr Posts Skills - Automations.app", and the listing has an "Add to Claude" link for it. According to its listing, the plugin is a set of 14 practical Agent Skills. Those skills are described as covering the writing, formatting, tagging, planning and reviewing of Tumblr posts, media, reblogs, community discussions and queue-ready editorial calendars. Each skill has its own name and job. Among those shown under "What's included" are tumblr-accessibility-review, tumblr-blog-post-brief, tumblr-campaign-announcement, tumblr-community-conversation, tumblr-correction-review and tumblr-editorial-calendar.